**Where the right credential comes from**

Obafemi is a consultant automating account setup for a client that uses the Claude API. The client gave him an Admin API key, and he asks whether it is enough to manage which service accounts belong to each workspace.

It is not. The five service account workspace member endpoints (list, create, get, update and delete, all under `/v1/organizations/workspaces/{workspace_id}/service_accounts`) do not accept Admin API keys. Each requires an OAuth access token with the `org:admin` scope.

That token has two possible origins. The first is this command:

```
ant auth login --scope org:admin
```

The second is a workload identity federation (WIF) rule. Anthropic's documentation points to the guide "Manage WIF with the Admin API" from each of these endpoints. Obafemi picks one of the two routes and uses the resulting token for all five operations.